**Making a stopped session container upload its memories**

For a per-session container in self-hosted Claude Managed Agents to save memory store changes after being stopped, its entrypoint must convert SIGTERM and SIGINT into cancellation of the SDK worker. TypeScript does it by aborting the `signal` handed to the worker:

```typescript
process.once("SIGTERM", () => controller.abort());
process.once("SIGINT", () => controller.abort());
await new EnvironmentWorker({ client, workdir: "/workspace", signal: controller.signal }).handleItem();
```

Go cancels the context, for instance one from `signal.NotifyContext(ctx, os.Interrupt, syscall.SIGTERM)`. Python cancels whichever task is running `handle_item()` or `run()`. The wiring is left to the application because `EnvironmentWorker` installs no signal handlers.